A startup's technical lead is deciding whether a persistent notes store for their research agent deserves a sprint. He wants numbers showing what a small notes file saves before assigning anyone to build it.

The feature is the Claude API's memory tool (`memory_20250818`). The API supplies the protocol, and the team implements the file backend that executes Claude's memory calls.

The Claude Cookbook context engineering notebook (March 20, 2026) offers one measured example. Session 1 left a notes file of roughly 3,000 tokens. Given that file, Session 2 skipped four documents of about 27,000 tokens each and read only the four it had not covered. Its context stood at 170,401 tokens after those reads. The same task with an empty memory directory reached 332,824 tokens after reading all eight. These figures come from one demo workload, in which the follow-up task overlapped with half of the documents already read.